Messages queued in Claude Code can be sent right away, along with the draft you are typing, by pressing `Ctrl+X Ctrl+S` or `Ctrl+Enter`. This requires Claude Code v2.1.275 or later. If `Ctrl+Enter` behaves like an ordinary `Enter`, a terminal that does not report extended keys would explain it, and `Ctrl+X Ctrl+S` is the binding that functions in every terminal. In shell mode, the shortcut does nothing more than add your command to the queue.